# Code Review: Version Checks in an MCP Server

This review checks a TypeScript Model Context Protocol (MCP) server against SEP-2575 (created 2025-06-18, Final). The proposal preserves the design as accepted, and the current MCP specification remains authoritative. The author submitted this error type for rejected protocol versions:

```ts
export const UNSUPPORTED_PROTOCOL_VERSION = -32022;

export interface UnsupportedProtocolVersionError extends Omit<
  JSONRPCErrorResponse,
  "error"
> {
  error: Error & {
    code: typeof UNSUPPORTED_PROTOCOL_VERSION;
    data: {
      requested: string;
    };
  };
}
```

The description says the error is sent only for unrecognized versions, that requests without a version header are accepted, and that `stdio` keeps separate semantics.

**Comment 1: `data` is incomplete.** The code `-32022` and `requested` are correct, but the list of versions the server supports is missing:

```ts
data: {
  supported: string[];
  requested: string;
};
```

**Comment 2: known versions count too.** The server MUST return this JSON-RPC error for every version it does not implement. That includes versions it recognizes but declined to support, experimental or draft ones for example. On HTTP the status MUST be `400 Bad Request`.

**Comment 3: the header is mandatory.** HTTP clients MUST send `MCP-Protocol-Version`, as in `MCP-Protocol-Version: 2025-06-18`, to state which specification version applies to that one request. Servers should reject a request whose version is absent or unsupported.

**Comment 4: do not let the transports diverge.** The proposal wants its stateless principles applied consistently, with `stdio` and `http` kept in sync. That lets developers learn the semantics once, eases transport-agnostic libraries and tooling, and prevents protocol fragmentation.